**Attach request: what to send right afterward**

The attach request links a workspace to your customer-owned Amazon S3 bucket under Enterprise Frontier Safeguards (beta), but the link starts working only after a delay. In the meantime, Sealed Safety Data from a workspace that had no safety data bucket might go to Anthropic-managed storage. Anthropic's servers don't all pick up the change at once, so the first new object in the bucket isn't yet the signal for real traffic. Keep to test requests with no sensitive data until 10 minutes after that object arrives.